**The Tunnels REST API**

The Tunnels REST API is the interface for managing MCP tunnels on Claude Platform, a feature in research preview. It lives at `/v1/tunnels`. It supports creating, listing and archiving tunnels, registering certificate authority (CA) certificates, and revealing or rotating the tunnel token. Requests to it carry the beta header `anthropic-beta: mcp-tunnels-2026-06-22`.